If you open a design in Claude and find a single page with nothing to draw or insert with, you may be looking at a project that was moved from standalone Claude Design. Such projects have no canvas until a page is converted, which provides the full canvas and its tools. Until then, look along the top for Pages, Export and Properties, and expect just two controls along the bottom: Comment and Ask Claude.